**Building the list of GitHub accounts approved for linking to Claude**

Being linked already doesn't put a GitHub organization on a Claude organization's allowed list, so an Owner (Team or Enterprise plan) has to approve it explicitly. For organizations shown in the table, the path is **Organization settings > Git providers**, the GitHub section, **Choose organizations**, a selection, and then **Allow**. A personal account, or an organization the table lacks, is approved by entering its GitHub username or organization name under **Allow by name**. That step may prompt the Owner to connect their own GitHub account, which doesn't create any links.